The owner of a small translation agency wants an agent that reads job requests from a tool behind a login and, someday, remembers each client's preferred terminology. She worries that a first version will leave out what she needs. The interview guide in Anthropic's launch-your-agent skill scopes a Claude Managed Agents build into versions rather than gatekeeping by primitive, meaning a configurable building block.

Any primitive (MCP connector, vault, memory store, custom tool, document or custom skill, schedule, even multiagent) belongs in v0, the first version, on two conditions: the core job doesn't work without it, and it can be wired now, for example because the credential is on hand. Whatever the job wants but doesn't need on the first pass goes into NEXT-DIRECTIONS as numbered increments v1, v2, …, each with its mechanism. That way "not in v0" reads as "scheduled for v1", never "cut".